# Code review: moving a Ruby service off a pre-release Anthropic SDK

**Pull request:** update a service written against the earliest 0.1.0 pre-releases of the Anthropic Ruby SDK.

**Comment 1, cloud client names (blocking).** The service still refers to the nested class names. Version 0.1.0-beta.7 (2025-05-15) renamed both as a breaking change:

```diff
- Vertex::Client
+ VertexClient
- Bedrock::Client
+ BedrockClient
```

**Comment 2, Ruby version (blocking).** The CI matrix lists Ruby 3.0. The minimum supported Ruby became 3.1 in 0.1.0-alpha.1 (2025-04-08), so that job should go.

**Comment 3, other alpha.1 breaks.** Please look over the `rescue` clauses, because 0.1.0-alpha.1 flattened the error hierarchy. That release also switched the type definitions for Sorbet, the Ruby type checker, to tagged enums, began encoding objects in multipart encoding as JSON, and supported `for item in stream` iteration on `Stream`s. All four were marked breaking.

**Comment 4, uploads.** The helper that opens a file only to pass a raw IO handle can be simplified, since 0.1.0-beta.2 (2025-04-09) accepted a `Pathname` alongside IO handles. Where the upload needs an explicit content type, the `FilePart` class has supported specifying one since 0.1.0-beta.7.

**Comment 5, optional cleanup.** The 0.1.0-beta.7 release replaced some of this service's workarounds. It enabled setting the base URL from an environment variable, exposed base client options as read-only attributes, exposed recursive `#to_h` conversion, and supported webmock for testing. It also raised the default connection pool size limit to a minimum of 99, which is worth checking against the assumptions in the load test.